The system prompt is a useful part of an offering built on Claude Platform, but it can't carry the non-promptable classification alone. That classification goes to offerings with limits enforced by the product. However carefully the prompt is worded, the product still has to restrict what end customers can send, what they can see, or both. A well-written prompt helps, and enforcement in the product is what the classification depends on.